**Two ways to attach Safari Web Inspector to the Claude Office add-in**

Once a Mac is set up for inspection, open the Claude Office add-in's task pane first, because Safari lists it only while the pane, not just the Office app, is open. From there, the debug command in Anthropic's `claude-for-msft-365-install` plugin offers two routes. One is a right-click inside the pane followed by **Inspect Element**. The other starts in Safari: choose Develop, then your machine's name, then the add-in host, which is your configured domain outside production and `pivot.claude.ai` in production.